# Worked Example: Three Subagents for a Release Summary on the Claude API

An agent on the Claude API prepares a weekly engineering summary from merged pull requests, closed tickets and test reports. The three analyses do not depend on each other. The durations below are invented for illustration.

**Time.** Assume the analyses take 20, 12 and 8 seconds. Done in sequence, they total 40 seconds. Now run each as a subagent, meaning a separate request with its own context that hands back only its finding. Launched concurrently, the three finish in 20 seconds, the length of the slowest.

**Model and effort.** Nothing requires the subagents to share the main agent's model or effort level. Match both settings to the subtask: tallying test outcomes may call for different ones than interpreting ticket discussions. Judge the choice on the finished summary's seconds, quality and cost. A subagent that looks fast alone is a poor choice if the summary gets worse or arrives later.

**Cost.** Each subagent reads its own context, so total spend can rise. Sending all three at the same moment also means that they do not share a prompt cache, even if they begin with identical instructions. If the team has a cost limit per summary, compare it with the sum of the main agent and all three subagents.

**Scaling up.** Producing summaries for fifty teams turns this into a job whose finish time matters. Running the teams' independent tasks concurrently, and packing several items per request where the task allows, shortens it until rate limits become the bound.